**Q: We think we've hit a bug with our Claude Code self-hosted runners. Who do we tell?**

Contact your Anthropic account team. That is the route for reporting issues with Claude Code self-hosted environments, the feature that runs Claude Code cloud sessions on runners you deploy inside your own network. It's in public beta on Team and Enterprise plans.

To investigate on your side as well, you can get guided diagnosis by running the doctor subcommand on the runner host:

```bash
claude self-hosted-runner doctor
```

It starts an interactive Claude Code session that has the runner's logs and state attached.